**Which HTTP method updates a Managed Agents vault?**

*I assumed I'd send a PATCH or PUT to edit an existing vault on the Claude API. Is that right?*

The method for this operation is POST. The Claude API's Update a Vault endpoint, part of the Managed Agents beta, is:

```
POST /v1/vaults/{vault_id}
```

The path parameter `vault_id` is a string that uniquely identifies the vault you want to change, for example `vlt_011CZkZDLs7fYzm1hXNPeRjv`. A vault is the object that stores credentials for agents to use during sessions. On the Claude API the full URL is `https://api.anthropic.com/v1/vaults/$VAULT_ID`, with your vault's identifier in place of `$VAULT_ID`, and example requests include the header `anthropic-beta: managed-agents-2026-04-01`.